**I run a little online shop and most of my sales come through Shopify and PayPal. Can I get those, plus my bank activity, into QuickBooks through Claude?**

Yes. After your QuickBooks account is connected to the Intuit QuickBooks plugin in Claude, ask Claude to help you connect your bank accounts and cards. You can also bring in sales from services like Shopify, PayPal, Stripe, and Square.

Connecting QuickBooks comes first, and you do that the first time you use the plugin by signing in with your Intuit account. The plugin is available in the United States on web and desktop, and some features depend on your QuickBooks plan.